One overall failure rate on an eval of a Claude-powered app treats a timeout, a refusal, a harness or serving error and a wrong answer as the same event. Only the last of these is a genuine capability miss, so the combined figure conceals how much of the shortfall reflects ability. Whenever zeros come from such different causes, the counts belong in separate categories. That separated count is the failure taxonomy in the report that closes a `/claude-api hillclimb` run.